A research lab's systems engineer has listed everything attached to a Claude project and now holds names and IDs, but what she wants is a local copy of the material itself: the PDFs and the written notes.

In the Claude Compliance API, listing and retrieving are separate steps. List project attachments (`GET /v1/compliance/apps/projects/{project_id}/attachments`) supplies the IDs, and two other endpoints deliver the content, one per kind of attachment.

For an attached file, `GET /v1/compliance/apps/chats/files/{claude_file_id}/content` downloads the raw binary content. The path sits under `chats/files` even though the file is attached to a project.

For an attached project document, which is plain text, `GET /v1/compliance/apps/projects/documents/{claude_proj_doc_id}` fetches the text content.

Her script therefore sends each file ID to the first endpoint and each project document ID to the second.